The writing rules of business-pulse, a skill in Anthropic's small-business plugin that produces a one-page business snapshot, start with "Numbers lead, words follow." Claude is told never to write "revenue is healthy" and to write something like "USD 43k this month, ▲ 8% MoM" (month over month) so the owner can judge. Names and dollar amounts take the place of adjectives. Filler is banned as well: a section with nothing worth reporting says "No material changes" and the pulse moves on.